**Choosing where a note for Claude Code belongs**

Who needs a note, and where it should apply, decides which file it goes in. Guidance that every engineer on a team should share belongs in the file checked into git, which is the Project scope. Notes that are just from you to Claude stay out of git, in the Local scope. Anything that should apply across all projects goes in the User scope. Claude Code supports all three as separate `CLAUDE.md` files.